Kept thinking blocks are thinking from earlier assistant turns that the Claude API leaves in the history on models such as Claude Opus 4.5, Claude Sonnet 4.6 and Claude Haiku 5.5. They become part of later requests' input, where they take up context window space and are billed as input tokens like the rest of the conversation. That charge comes on top of the single output-token charge made when the thinking was generated.